A team that wants to know whether running Claude in its pipeline is working can look at data it already has. The CI/CD pipeline logs show what share of failures were triaged with no human being paged, which serves as the early signal. CI systems and deployment tooling already emit DevOps Research and Assessment (DORA) measures, which trail behind. These are the leading and lagging indicators, respectively, for the CI/CD play in Anthropic's AI-native SDLC playbook.